A "surface region", as Binder Gauntlet's back-tests define it, is computed per residue class, such as positive (K, R) or negative (D, E). For each exposed residue of the class, the accessible surface of all exposed residues of that class whose Cβ lies within 10 Å of it is summed, and the maximum over residues is reported. Exposed means relative accessibility ≥ 0.20 in the binder alone. The measure is a residue-level analogue of the spatial-aggregation-propensity neighbourhood sum and is not a clustered patch.